**Seeing the answer, the time and the tool calls together**

One printed block can show what a Claude agent team answered, how many seconds it took, how many helpers the lead spawned, and how many task-tool calls were made per agent and overall. In the smoke test of the September 18, 2026 Claude Cookbook notebook "Multi-agent teams under latency pressure and budgets" (Python, default model `claude-fable-5-1`), the block's header read:

```text
ANSWER after 9s wall-clock, 4 helper(s) spawned:
```

A run with a latency budget also names the budget in that header. The function that prints the block from a `run_team` result is `print_summary(result)`.